**Q: Uh oh. I pointed `CLAUDE_CONFIG_DIR` at a new folder to troubleshoot, and Claude Code is walking me through setup like I just installed it. Did something go wrong?**

That's the expected result. `CLAUDE_CONFIG_DIR` tells Claude Code to use a different configuration directory in place of `~/.claude`. On the first launch with a fresh directory, you go through the first-run setup screens again, and seeing them is a sign that the clean directory is in effect. Finish the setup, then repeat whatever triggered your problem. Keep in mind that managed settings still apply in this session, and connectors still load if you log in with a claude.ai account.